The `playground` skill in Anthropic's claude-plugins-official repository gives Claude four steps for building an interactive HTML playground. First, identify the playground type from the user's request. Second, load the matching template from `templates/`. Third, follow that template; if the topic fits none cleanly, use the closest one and adapt it. Fourth, after writing the HTML file, launch it in the user's default browser with this command:

```
open <filename>.html
```